A runbook for a brewery's inventory-ordering agents needs one line that sends a test alert. The trouble is that the team has two Docker Compose hosts, one of them an Arm machine, and the author doesn't know where the server program sits inside the container.

For self-hosted Claude Managed Agents on Docker Compose, the `cma-server` binary is at `/opt/cma-server/bin/linux_amd64/cma-server`. On an Arm host, `linux_arm64` replaces `linux_amd64` in that path. Its `check-mail` subcommand sends a test email and reports whether the SMTP server accepted it:

```bash
docker compose exec cma-server /opt/cma-server/bin/linux_amd64/cma-server check-mail \
  -config /etc/cma-server/config.yaml -to user@example.com
```

The runbook therefore gets two variants, with the Arm one calling `/opt/cma-server/bin/linux_arm64/cma-server`. In both, the recipient's address takes the place of `user@example.com`, and the test is repeated for each recipient.